The lobby screen of a coworking space should show a one-line morning greeting. What appears is a jumble of brackets and field names, because the script hands `response.content` straight to the display.

In the Anthropic Python SDK, `response.content` from the Claude Messages API is a collection of blocks, each with a `type` such as `"thinking"` or `"text"`. The assistant's words are in the text blocks, so the script filters for them:

```python
import anthropic

client = anthropic.Anthropic()
response = client.messages.create(
    model="claude-opus-5-6",
    max_tokens=16000,
    messages=[{"role": "user", "content": "Write a one-line morning greeting."}],
)
greeting = next((b.text for b in response.content if b.type == "text"), "")
```

The expression yields the text of the first text block only. When the response holds no text block, it yields the empty string `""`, which the screen can treat as a cue to keep its previous greeting.